An engineer connecting a plant system to Claude benefits from an early guess at how reachable that system is, but such guesses go stale fast, since a product rated Tier 3 one quarter can become Tier 1 the next. For that reason the tier ratings for common plant software in the Claude for Manufacturing plugin come with an instruction to check them again when the connector is built. Those ratings live in `known-systems.md`, under the plugin's `custom-connector` skill in the anthropics/claude-plugins-official repository on GitHub.